`/claude-api prompt-audit` and `/claude-api cost-optimize` are two Claude Code commands that the single agent loop kit (anthropics/single-agent-loop-kit) hands work to. The kit, a starter for moving subagents toward one agent loop, uses `/claude-api prompt-audit` in step 5 to find instructions written for older models. Step 5 is upkeep, described in `skill/steps/05-upkeep.md` as shrinking the prompt, pruning skills and settling ownership. `/claude-api cost-optimize` is for trimming spend once the design has settled.